**Q: In one busy channel we only want Claude involved when somebody mentions it. I figured that's an all-or-nothing setting for the whole workspace. Is it?**

It's chosen per channel. Claude Tag, which is Claude working in your team's Slack channels, can be ambient or mention-only, and you set which with the `How Claude participates` choice on that channel's `Configure` page. Setting the busy channel to mention-only there applies to that one channel. The page opens from the `Configure` link in the footer of Claude's replies in Slack, except in Grid-shared channels, which have no such link. Written instructions are the other tool for shaping how Claude Tag behaves.